A new administrator at a publishing company inherits the organization's Claude API account and tries to register the team's bucket. The API answers with a conflict, and she suspects a predecessor may have done this step already.

Her suspicion fits the error. The beta External Storage endpoints of the Claude API, which register buckets in an organization's own cloud account, return `storage_already_registered` with HTTP status 409 when the organization already has External Storage for that bucket and has not deleted it. The details type is `BetaStorageAlreadyRegisteredErrorDetails`. To find the existing entry, she lists the organization's External Storage, which comes back newest first:

```
GET /v1/organizations/external_storage
```

The storage for her bucket is in that list.